The single-agent-loop-kit's Baseline step has an "ask first" rule. Before writing any task or runner, Claude tells the person what is missing, asks for two things in one message, ends its turn and waits. The first is a way to run the system on a test request without touching production: the entry point, plus test accounts, a sandbox or stand-ins for anything that reads or writes real customer data. The second is ten to twenty real transcripts, tickets or logged requests, or, failing that, each subagent's most common requests. The answers go into `PLAN.md` because a later session needs them.